A tenant in Claude for Government is one agency's deployment of the product. Inside the tenant sit the agency's organizations, and each organization in turn contains its users, its seats, and its settings. Two administrative roles line up with these two levels: tenant administrators are responsible for the tenant as a whole, while an owner is responsible for the particular organization they own.